MCP servers, short for Model Context Protocol servers, supply the tools that agents in self-hosted Claude Managed Agents use to work in other systems. An issue tracker is a typical example. Two situations call for them: agents need to read or update data in a service that your team uses, or you have internal tools that can be reached only from your own network.